The Claude Console is the entry point for people whose organization has already been granted self-hosted Claude Managed Agents. A member of such an organization signs in at https://platform.claude.com and switches to that organization. Everyone else has to request access first, which is done by contacting their Anthropic account team.